**Who checks the signatures at upgrade time?**

Upgrading a Claude Enterprise MCP tunnel brings in a release whose signatures the deployment tools won't examine: Docker, Argo CD and Helm all skip them. The engineer therefore verifies them before each upgrade, exactly as before each install. Three signed items are involved, all carrying signatures from Anthropic's release workflow: the Helm chart, the `tunnel-client` image, and the proxy image named `tunnel-gateway`.